**Who tells you that an organization event was lost?**

Nobody does. With organization webhooks on the Claude API (beta), a dropped event, a disabled endpoint, and an event skipped for a disabled endpoint all pass without a message from Anthropic. Finding the gap is your task, done through a catch-up. Begin with the endpoint and make sure its `state` value is `enabled`. After that, examine whatever your event groups cover, such as user profiles, encryption keys, or customer-owned storage buckets.